**Which Opus models work with structured outputs?**

*We have services pinned to several Claude Opus versions, some of them older. Before I roll out schema-constrained JSON across all of them, which Opus model IDs actually support it?*

Seven Opus models support structured outputs, the Claude Platform feature that makes Claude's response follow a JSON schema you send with the request:

- `claude-opus-5-6`
- `claude-opus-5-5`
- `claude-opus-5`
- `claude-opus-4-8`
- `claude-opus-4-7`
- `claude-opus-4-6`
- `claude-opus-4-5-20251101`

Compare each service's pinned ID with this list. Only the Opus 4.5 entry includes a date suffix, `20251101`. In the Python SDK, any of these IDs can be the `model` argument of `client.messages.parse(...)`, with your Pydantic class passed as `output_format`.